**Q: In the Zoom Video SDK for Linux, I assumed the video helper is also how I get another participant's video. Is that right?**

No. The video helper controls your own camera. Another user's video arrives through a pipe, an `IZoomVideoSDKRawDataPipe*` that belongs to that user. Take the `IZoomVideoSDKUser*` from a callback such as `onUserJoin`, call `GetVideoPipe()` on it, and subscribe with a resolution and a delegate that will receive the frames. Their screen share works the same way through `GetSharePipe()`. The Zoom plugin's Video SDK guide shows both:

```cpp
IZoomVideoSDKUser* user = /* get from onUserJoin */;
IZoomVideoSDKRawDataPipe* pipe = user->GetVideoPipe();
pipe->subscribe(ZoomVideoSDKResolution_720P, videoDelegate);

IZoomVideoSDKRawDataPipe* sharePipe = user->GetSharePipe();
sharePipe->subscribe(ZoomVideoSDKResolution_720P, shareDelegate);
```